A frontend developer building a staff dashboard on the merchant agent from Anthropic's repository anthropics/commerce-agents sees a change preview on screen and wonders where its values come from. She also needs to know which code shapes the results that tools return.

Two modules of the `merchant_agent` package divide this work. `enrichment.py` resolves metric picks to session values, joins digest items to records, and builds the preview from the staged record, which answers her first question. It also handles partial payloads while streaming. `serialization.py` builds the tool-result payloads: the search header, the listing record with variant rows, the pricing context and alerts. A wrong preview sends her to `enrichment.py`, while a malformed listing result sends her to `serialization.py`.